An insurance quoting team uses Claude Platform on AWS and runs a collector that receives OpenTelemetry trace deliveries. They allowed Anthropic's fixed outbound ranges, `160.79.104.0/21` and `153.61.208.0/20`, on the collector's firewall, yet the deliveries are still blocked.

The cause is the platform. Outbound ranges are the addresses from which Anthropic sends requests to your systems, but on Claude Platform on AWS, OpenTelemetry trace deliveries come from other addresses, and those addresses can change. A rule built on the two fixed ranges won't match them, and a rule built on addresses seen in today's logs may stop matching later.

Traces aren't the only exception. On Claude Platform on AWS and on some other clouds and regions, some calls come from unlisted addresses, which can also change. The team shouldn't assume that the fixed ranges account for every call their systems receive.